**Using Claude with Microsoft 365 in a HIPAA-ready organization**

A Claude Enterprise organization that wants Claude's Microsoft 365 offering can enable it, but should not assume that Anthropic's Business Associate Agreement (BAA) extends to all of it. Certain features remain in beta and sit outside the BAA, and the administrators who switch it on answer for their workforce's compliance with applicable legal obligations. These terms apply to Claude for Microsoft 365.